An Enterprise plan member who can't make animations in Claude may simply be seeing the default: on Enterprise, the animation feature remains off until an owner goes to Organization settings > Artifacts and turns it on. Team plan members are in the opposite position, since their plan starts with it enabled. The feature in question is Claude Motion, which is in beta and offered on Team and Enterprise plans.